**I'm new to the Zoom Video SDK on Windows. Which calls actually turn captions on and off, and what should I check along the way?**

The live transcription example in the partner-built Zoom plugin (Anthropic's knowledge-work-plugins repository) works through a helper object of type `IZoomVideoSDKLiveTranscriptionHelper*`. It fetches the helper from `m_sdk`, its `IZoomVideoSDK*`, and fails if the pointer is null. It then checks `canStartLiveTranscription()`, calls `startLiveTranscription()`, and treats `ZoomVideoSDKErrors_Success` as success. With logging removed:

```cpp
m_helper = m_sdk->getLiveTranscriptionHelper();
if (!m_helper) {
    return false;
}
if (!m_helper->canStartLiveTranscription()) {
    return false;
}
ZoomVideoSDKErrors err = m_helper->startLiveTranscription();
if (err == ZoomVideoSDKErrors_Success) {
    return true;
}
return false;
```

To turn captions off, the example calls the same helper's `stopLiveTranscription()`.